`permissionMode: "plan"` and `tools: ["AskUserQuestion"]` are the two options that the Claude Agent SDK's AskUserQuestion HTML previews demo passes so that Claude actually uses `AskUserQuestion`, the tool for asking clarifying questions. They sit next to the `toolConfig` option that enables HTML previews in the TypeScript server's `query()` call:

```ts
permissionMode: "plan",
tools: ["AskUserQuestion"],
toolConfig: { askUserQuestion: { previewFormat: "html" } }
```